**Checklist: is the right Claude Code binary running, and can it run?**

Use this when `claude --version` prints a version but `claude` crashes or hangs at startup. Every check needs `claude` on your PATH, so a "command not found" reply from `claude --version` means PATH has to be fixed before anything else.

**1. Locate the binary.** On macOS or Linux, confirm that it exists and is executable:

```bash
ls -la "$(command -v claude)"
```

In Windows PowerShell, the equivalent is:

```powershell
Get-Command claude | Select-Object Source
```

**2. On Linux, look for missing shared libraries.**

```bash
ldd "$(command -v claude)" | grep "not found"
```

Any library listed may need a system package installed. Alpine Linux and other musl-based distributions have their own issue to investigate, a mismatch between musl and glibc binaries.

**3. Confirm that it executes** by running `claude --version`.

**4. Prefer the native copy if step 1 pointed to an npm one.** Multiple installations can cause version mismatches or unexpected behavior, and the native install is the recommended one to keep. On macOS or Linux, a permission error may stop `npm uninstall -g` from removing the npm copy. PATH order works around that. Create `~/.local/bin/claude` with `claude install` if it is absent, then put `~/.local/bin` at the head of PATH using `export PATH` commands for Zsh or Bash, even if the directory is already listed further along. From a new terminal, `which -a claude` should show `/Users/you/.local/bin/claude` or `/home/you/.local/bin/claude` before any other entry.